**The `anthropic` pin, the lockfile and the interpreter**

The `anthropic` requirement has to point at 1.x before an upgrade of the Claude API's Python SDK is finished, written in whatever pin style the project already uses. The lockfile is then regenerated and the new packages are installed; pre-commit hooks may need them present in order to run. The interpreter must be Python 3.10 or later. With 1.x installed, this command confirms the environment:

```bash
python -c "import anthropic, httpx2; print(anthropic.__version__)"
```